Every customer review that a restaurant analytics startup scores goes to Claude Sonnet 5.6 as a standard Claude API call, with the same lengthy scoring rubric attached each time. Reports go out monthly, so nothing is urgent, yet the bill keeps climbing.

This workload suits two features used together. Prompt caching lowers the cost of repeated context like the rubric, and the Batch API is meant for tasks that aren't time-sensitive. Their discounts combine, and using both costs significantly less than standard API calls. The size of the caching portion depends on the model, because cache read prices differ. In standard pricing, Claude Sonnet 5.6 charges $2 per million base input tokens and $0.10 per million tokens for cache hits, while Claude Sonnet 5 has the same $2 base price and charges $0.20 for cache hits.